A request that overflows the context limit cannot succeed if sent again as is. When the rejection comes from the input and `max_tokens` together being too large, Claude Code retries with a lower `max_tokens`. It switches from retrying to compacting once no reduced value could fit, as with a conversation that nearly fills the context window, or once the value cannot be cut further. Before v2.1.218, Claude Code could keep re-sending a reduced request that still didn't fit until its retry budget ran out.